**Re-inserting a thinking block**

Re-insertion means sending a thinking block again after earlier requests left it out. In the Claude API, on models with preserved thinking (Claude Fable 5.2, Claude Mythos 5.2, Opus 5.5+ and others), this invalidates whatever thinking the model produced during the block's absence. Each newer block's `signature` records the conversation as it stood without the missing block, and the restored history no longer matches that record. A block that has been removed therefore stays out for good.